When a system cannot be down, or its code changes too fast for a separate modernized copy to stay current, building the new version alongside and cutting over at the end is not the usual choice for a same-stack version bump. That build-and-cut-over pattern is how transform and reimagine modernizations proceed, according to Anthropic's September 2026 code modernization guide. The version-bump type, called an uplift, has a second option: changing the live codebase while developers keep working, which the guide calls modernizing in place.